## Runbook: permission and certificate failures when setting up Claude Code on Ubuntu or Debian

Three separate failures can interrupt a Claude Code setup on these systems. Match the message to a procedure.

### A. The apt signing key won't save

*Message:* `curl: (23) Failure writing output to destination` or `curl: (23) client returned ERROR on write` while downloading the apt signing key for Claude Code packages or the desktop app.

1. Read this as a write failure: curl couldn't write the file.
2. Copy the download command again from the install steps, keeping its `sudo`.
3. If the folder in the command's key path doesn't exist, create it by running `sudo install -d -m 0755` with the folder's path as the last argument.

### B. The TLS handshake fails

*Message:* `curl: (35) TLS connect error`.

Update the system CA (certificate authority) certificates, then retry:

```bash
sudo apt-get update && sudo apt-get install ca-certificates
```

The macOS equivalent is an operating system update, because the system curl there uses the Keychain trust store.

### C. The shell configuration file is not writable

*Message:* `bash: /home/you/.bashrc: Permission denied` when adding `~/.local/bin` to PATH. The Zsh form is `zsh: permission denied: /Users/you/.zshrc`.

1. Run `ls -l ~/.bashrc`, using whichever file the error names, and read the third field, which is the owner.
2. For a file owned by someone else, such as `root`, run `sudo chown $(whoami) ~/.bashrc`. Administrator rights are required.
3. For a file that you own, the problem is that it is read-only. Run `chmod u+w ~/.bashrc`.
4. Repeat the two PATH commands for your shell.